Nadia keeps a wiki page listing which Claude models her company's proxy offers, and data scientists still message her to ask what they can choose in Claude Code. She would prefer that the tool show the list itself.

Claude Code's model discovery does this. When an LLM gateway, the product that forwards Claude Code's requests to a model provider, serves the endpoint below, Claude Code can populate its model picker from the gateway:

```
GET /v1/models
```

Serving this endpoint is optional, and a gateway meets Claude Code's requirements without it. Nadia has one condition to check: model discovery treats any redirect as a failure, so that the credential cannot leak to a redirect target. Developers need the exact address at which the gateway serves HTTPS.